After a week of work, the team behind a museum audio-guide generator believes that its containers now sign in with short-lived tokens. Nothing fails and nothing warns them, yet the old Claude API key is still doing the authenticating.

The cause is the Anthropic SDK's credential precedence. `ANTHROPIC_API_KEY` ranks above the tiers used by Workload Identity Federation, the feature that trades an identity provider's JWT for a short-lived Anthropic access token. The first credential found wins, so one forgotten key overrides federation silently.

During a migration, confirm that `ANTHROPIC_API_KEY` is unset in every place the workload runs. For the museum team that means the container environment, the CI secrets and any shell profiles. Then check the result from inside the workload:

```bash
ant auth status
```

This CLI command reports which credential won.